**An edited helper that keeps acting the old way**

Noor maintains a competitor-tracking tool. Yesterday she rewrote her search helper's instructions to demand quotes for every claim, yet the planning agent's delegated tasks still come back in the old style.

The cause is how Claude Managed Agents (beta `managed-agents-2026-04-01`) stores a team. The orchestrator, her planning agent, names its workers in the `predefined_agents` list of its `multiagent` block. That list is snapshotted when the orchestrator is created or updated, so a later change to a worker's definition doesn't reach the orchestrator by itself.

Noor must update or recreate the orchestrator after changing the worker. That is also the moment to revise how the orchestrator's system prompt describes the worker, because the orchestrator can't see worker prompts and nothing on the server checks that the two agree.